The default of `egress.swap_header_names` is a single header, `Authorization`. In self-hosted Claude Managed Agents, this setting (`CMA_EGRESS__SWAP_HEADER_NAMES`) names the request headers in which the egress gateway may place a credential's value. A list that you write takes the place of the default entirely, so `Authorization` stays eligible only if you include it again. Like the other gateway settings, it can be set only together with `egress.gateway_enabled: true`.